The Tunnel OAuth configuration is a connector setting in Claude Enterprise that holds the OAuth URLs for an MCP server reached through an MCP tunnel, so the metadata documents can stay as they are. It has five fields: **Issuer**, **Authorization endpoint**, **Token endpoint**, **Registration endpoint (optional)** and **Requested scopes**. When filling in an endpoint, take its path, for example `/oauth/token`, from the authorization server's metadata and copy it without any change.